A new handoff contract in Claude for Manufacturing, a plugin in anthropics/claude-plugins-official, gives each of its fields a type, a source and a missing behavior. The missing behavior states what the consuming skill does when that field is absent. The contract also includes a worked example. The example is there because it makes a shape mismatch obvious to a reader, which a table of fields cannot do by itself.